Turning on the usage credits toggle for a Claude Pro, Max, or Ultra plan is not the last setup step, because use past the plan's included limits has to be covered by purchased credits. The subscriber picks an amount, clicks "Continue," and sees when those credits will expire before confirming. That purchase starts in Settings > Usage with the "Buy usage credits" button.